**Curious newcomer: how do my tools look to Claude under programmatic tool calling, and why does that form help?**

They appear as callable Python functions. Claude is trained on large amounts of code, and this presentation lets supported models such as Claude Sonnet 5.6 and Claude Opus 5.6 use that strength.

Chained calls, loops and conditionals become ordinary Python control flow in place of a series of model round trips. Checking budget compliance for 20 employees, for example, takes a single script. Claude's code also filters and aggregates large tool outputs, or writes them to files, and only the final output enters the context window, such as the few employees who exceeded their limits. The feature requires the code execution tool at `code_execution_20260120` or later.